**The Data template for Claude artifacts**

Data is an artifact template in Claude that builds dashboards, data stories, narrated short videos, and letters from a data warehouse or connected apps. Each chart shows its query and when it was last refreshed. The template is on by default on Team plans. On Enterprise plans it turns on by default on November 20, 2026, and an admin can turn it on sooner under Templates in Organization settings > Artifacts.